**In the Zoom plugin's multi-format RTMS transcript example, what are the times measured from, and how long does each subtitle cue last?**

The answer depends on the file. For VTT and SRT, the example in the partner-built Zoom plugin's RTMS skill (anthropics/knowledge-work-plugins) stores the timestamp of the first transcript segment and measures every cue relative to it. Each cue gets a fixed 2-second duration, whatever the length of its text. The plain-text file differs: every line there carries an absolute ISO timestamp.

```javascript
if (startTimestamp === null) {
  startTimestamp = timestamp;
}

const relative = timestamp - startTimestamp;
const endTime = relative + 2000; // 2 second duration

// Plain text
const txtLine = `[${new Date(timestamp).toISOString()}] ${userName}: ${text}\n`;
```